**Questions and answers: deploying Claude Gateway on GCP from the claude-code example**

These questions concern `examples/gateway/gcp` in the anthropics/claude-code GitHub repository, a working example (not a supported production deployment) for running Claude Gateway on Google Cloud.

*Which Google Cloud services does the example use?*
It uses either Cloud Run or GKE, together with Cloud SQL for PostgreSQL and Secret Manager. Authentication to Agent Platform, which was formerly named Vertex AI, is done with a service account.

*Where are the deployment steps written down?*
The walkthrough is at https://code.claude.com/docs/en/claude-apps-gateway-on-gcp.

*Is there a scripted version of that walkthrough?*
Yes. The file `setup.sh` scripts it end to end, and the tool that it uses is `gcloud`.

*What does the `terraform/` directory cover?*
It provisions the full architecture. The provisioning is a two-pass apply, and the details are in `terraform/README.md`.

*Which file is the template for the gateway's configuration?*
That is `gateway.yaml.example`, a gateway config template shaped for GCP.

*Which upstream and which identity provider does that template use?*
The template in `gateway.yaml.example` uses Agent Platform as its upstream. For the identity provider, abbreviated IdP, it uses Google Workspace.